`AssumeConsole` is the IAM action that a principal on Claude Platform on AWS needs in order to open the Claude Console. The managed policy `AnthropicFullAccess` allows it because its `aws-external-anthropic:*` wildcard covers the action. `AnthropicLimitedAccess` allows it only under a condition. A custom policy is another option and can grant `aws-external-anthropic:AssumeConsole` directly.